# Code review: structured outputs in a Java ticket service

A pull request adds JSON outputs (the Claude API structured outputs feature that makes the reply follow a schema) to a Java service using the Claude Java SDK. The schema class was submitted as a nested class without `static`:

```java
class TicketService {
    class Ticket {
        public String title;
        public boolean urgent;
    }
}
```

**Comment 1: change the class declaration.** A schema class for the Java SDK has to be either top-level or a `static` nested class. Write `static class Ticket`, or move `Ticket` out to the top level.

**Comment 2: keep the structured types.** Passing a class to `outputConfig()` makes the builder produce a `StructuredMessageCreateParams<T>`, and `create()` then returns a `StructuredMessage<T>`. The revised call reads:

```java
AnthropicClient client = AnthropicOkHttpClient.fromEnv();

StructuredMessageCreateParams<Ticket> params = MessageCreateParams.builder()
    .model(Model.CLAUDE_OPUS_5_6)
    .maxTokens(1024)
    .addUserMessage("Turn this into a ticket: checkout is down, fix today.")
    .outputConfig(Ticket.class)
    .build();

StructuredMessage<Ticket> response = client.messages().create(params);
Ticket ticket = response.content().stream()
    .flatMap(block -> block.text().stream())
    .findFirst().orElseThrow().text();
```

**Comment 3: no manual JSON parsing is needed.** The chain above picks out the first text block, and its last `text()` call already yields a `Ticket` instance. The name suggests a string, but on a `StructuredMessage<Ticket>` the value is the typed object.

**Comment 4: do not expect the schema to be adjusted.** The author's note assumed that the SDK would rewrite the schema as the TypeScript, C#, Go and PHP helpers do when they transform it. Java behaves differently. It derives the JSON schema from `Ticket.class` and checks it locally, and a constraint that the API doesn't support is rejected. Any constraint added to `Ticket` later has to be one the API accepts.